# Decision guide: blocking claude.ai and anthropic.com alongside Claude for Government

An agency that runs Claude Desktop on Claude for Government can block `*.claude.ai` and `*.anthropic.com` and still sign in and run model inference. None of the hosts used for sign-in, configuration, or inference sit under either domain. Four questions determine what else the block affects.

**Is the goal to keep personal and agency sign-ins apart?** They are already separate. A personal Claude account is unable to sign in to Claude for Government, and a Claude for Government account is unable to sign in to `claude.ai`. No shared sign-in surface exists to restrict.

**Which installer did the devices use?** The pattern `*.claude.ai` covers `downloads.claude.ai`. On devices set up with the standard installer, losing that host prevents Chat conversations, Cowork tasks, and Code sessions from starting, unless the app has already downloaded the components they need. Earlier downloads are only temporary protection, since app updates often change those components. The sandbox virtual machine, which runs Cowork shell commands and Advanced file analysis in Chat, then cannot start until the new versions arrive from that host. The offline installer variant includes the components, so devices installed with it are unaffected.

**Who will deliver updates?** Automatic application updates rely on hosts under these two domains. If you block them, your agency distributes updates itself.

**Are older app versions still deployed?** Before Claude Desktop 1.37937.0, web fetch in Code sessions first sends the page's hostname to `api.anthropic.com`. Those fetches fail wherever that host is blocked.